**Since my mounted repo already has a token in it, `vaultIDs` looks redundant in my Managed Agents session. What is it doing there?**

It supplies a different credential. A vault in Claude Managed Agents is a credential store, and here it holds the credential for the GitHub MCP server. The `github_repository` resource carries its own `authorization_token`. A PHP session that mounts a repository passes both `vaultIDs` and `resources` to the beta create call, along with `agent`, `environmentID` and `asyncTools`:

```php
$session = $client->beta->sessions->create(
    agent: $agent->id,
    environmentID: $environment->id,
    asyncTools: ['type' => 'enabled'],
    vaultIDs: [$vault->id],
    resources: [
        [
            'type' => 'github_repository',
            'url' => 'https://github.com/org/backend',
            'mount_path' => '/workspace/backend',
            'authorization_token' => 'ghp_your_github_token',
        ],
    ],
);
```

The vault covers MCP authentication, and the resource entry holds the token for the mount.